Sofia writes scripts that branch one Claude Code conversation into several experiments. Her script needs to know each branch's identifier in advance, and so far she has been looking identifiers up afterwards and copying them into a log.

Branching a conversation is called forking a session. Claude Code 2.0.73, released December 19, 2025, added support for custom session IDs when forking. The method is to combine `--session-id` with `--fork-session` and with either `--resume` or `--continue`:

```
claude --continue --fork-session --session-id <new-id>
claude --resume <name> --fork-session --session-id <new-id>
```

In these commands, `<new-id>` is the ID that Sofia chooses for the fork, and `<name>` is the named session she resumes. Her script can record the ID before it launches the fork.